**Is there a separate Maven artifact for Managed Agents? I tried guessing coordinates with "agents" in the name and got nowhere.**

Use the Anthropic Java SDK itself, since Claude Managed Agents calls are made through its client. The groupId is `com.anthropic` and the artifactId is `anthropic-java`. A dependency entry with version 3.24.0 looks like this:

```xml
<dependency>
    <groupId>com.anthropic</groupId>
    <artifactId>anthropic-java</artifactId>
    <version>3.24.0</version>
</dependency>
```

Once it is installed, build a client with `AnthropicOkHttpClient.fromEnv()`. The Managed Agents resources are then reached through the beta namespace on that client, as in `client.beta().agents()`, `client.beta().sessions()` and `client.beta().environments()`.